Sessions and session events, agent configurations, environments, and webhooks can all be held under an organization's own encryption key on Claude Platform. The same is true of the memories and memory versions in a memory store (beta), the store itself, and dreams (research preview). All of this is data belonging to Claude Managed Agents (beta), and the feature that encrypts it is CMEK, or customer-managed encryption keys.